**I'm frontline support. If a customer reports what looks like unauthorized access, my understanding is that the customer-escalation skill lets me go straight to the security team without passing through senior support. Correct?**

That's correct. The customer-escalation skill in Anthropic's customer-support plugin says of its Any → Security path: "Security escalations bypass normal tier progression — escalate immediately regardless of your level". Any support tier uses it for potential data exposure, unauthorized access, a vulnerability report or a compliance concern. The escalation to the security team should state what was observed, who or what is potentially affected, the immediate containment steps taken, and an urgency assessment.